**Troubleshooting: a SCIM user was deleted but still belongs to the organization**

*Symptom.* The Claude Compliance API activity feed (`GET /v1/compliance/activities`) shows a `scim_user_deleted` activity for a user, yet that user keeps their organization memberships.

*Background.* The feed tracks SCIM users with three activity types: `scim_user_created` when a user is provisioned, `scim_user_updated` when the user is updated, and `scim_user_deleted` when the user is deleted. All three include a required `user_id` string, so the history of one person can be assembled by matching on it.

*Step 1: read `retained_by_another_directory`.* A value of `true` on the deletion activity explains the symptom. It means that another SCIM directory still lists the user, and for that reason the deletion removed none of the user's organization memberships.

*Step 2: find the directory.* Read `retained_by_idp_connection_ids`, an array of identity provider connection IDs shaped like "idpc_01Ab...". Each entry is a connection whose SCIM directory still lists the user. The array is empty or absent unless `retained_by_another_directory` is `true`.

*Step 3: compare with sign-ins.* An `sso_login_succeeded` activity names, in `idp_connection_id`, the identity provider connection through which the user signed in. Expect gaps here. The field is `null` or absent for a sign-in that was not matched to one of the parent organization's identity provider connections, and it is absent on activities that predate the field.

*If the flag is `null` or absent.* The activity does not settle the question, because three situations share that state: the deletion removed a membership, the user had no membership to remove, or the outcome was not determined.